**I swapped the token in my `anthropic_beta_vault_credential` config, and Terraform should pick up the difference on its own, shouldn't it?**

It won't. In the Anthropic Terraform provider, the secret arguments of `anthropic_beta_vault_credential` that end in `_wo` are write-only: Terraform never keeps them in state and never prints them in plan output. Because nothing is stored, Terraform cannot see that the value changed. To send a new value, also change the matching `_wo_version` argument, for example moving `token_wo_version` from 1 to 2 when you edit `token_wo`. Setting any write-only argument needs Terraform 1.11 or later.